**Q: What goes in `token_type` in the user cost report, and why is it null on my web search rows?**

On the legacy Claude Enterprise endpoint `GET /v1/organizations/analytics/user_cost_report`, `token_type` says which kind of token a row's cost is for. It has a value only when the row's `cost_type` (the cost component) is `tokens`. In every other case it is null, which includes `web_search` rows, `code_execution` rows and combined-total rows where `cost_type` itself is null.

The field takes one of five values:

- `cache_creation.ephemeral_1h_input_tokens`
- `cache_creation.ephemeral_5m_input_tokens`
- `cache_read_input_tokens`
- `output_tokens`
- `uncached_input_tokens`